**How memory outlives a throwaway container**

Persistence for a disposable Claude Managed Agents (beta) container in a self-hosted environment comes from an upload, so host storage plays no part. Before the sandbox exits, the `EnvironmentWorker` sends the agent's memory changes to the store (a kill would prevent this), and discarding the container removes the local copies with no cleanup step. Bind-mounting the memory directories to the host can therefore be skipped. What the image must provide for memory is write access to `/mnt/memory`.